A team lead is writing onboarding notes for new analysts. She wants one clear paragraph on who does what when a new automation is needed: what the person types, and what happens afterward.

For the CrowdStrike Falcon Fusion plugin in the Claude marketplace, the division is simple. The user describes the workflow to build. According to the listing, Claude then searches the action catalog for the right platform actions and resolves their IDs and parameters. It authors the YAML with the correct trigger configuration, which sets what starts the workflow, and with CEL expressions. It validates the file, imports it to the user's CID, and releases it for execution. The search comes first because Falcon Fusion action IDs are hex values that can be discovered only through live API search.